# Worked example: fitting a long shopping list into one MCP App message

A shopping list MCP App renders in Claude. Its view, one rendered instance of the app's UI, has a button, and when the user clicks it the view calls `app.sendMessage` to ask Claude to plan dinners from the list. Claude can refuse a message that breaks a length or character rule, so the developer works through those rules.

**Compose.** The message has to be a request that the user can read and agree to, and it has to contain everything Claude needs. The developer opens with "Plan three dinners from this shopping list:" and puts the items directly after it.

**Count.** The limit is 8,000 characters across all blocks, plus one for each block after the first.

* One block of 8,000 characters counts as 8,000 and fits.
* Blocks of 5,000 and 3,000 characters count as 5,000 + 3,000 + 1 = 8,001, which is over.
* Blocks of 3,000, 3,000 and 1,998 characters count as 7,998 + 2 = 8,000, which fits.

Splitting the text into more blocks uses up some of the allowance and never adds to it.

**Tidy the whitespace.** Five line breaks between groups of items is too many, since the most allowed in a row is three. Padding used to align quantities stays within 64 consecutive spaces or tabs.

**Remove invisible characters.** An English item name that contains a soft hyphen or a zero-width space has it taken out. Invisible characters are acceptable only where Claude recognizes them as part of an emoji or a writing system; Persian, Hindi and Thai are examples of such systems.